**Long-running work in Claude Code: backgrounding, stalls and compaction**

Four environment variables govern what happens when Claude Code work, including work handed to subagents, runs for a long time.

*Backgrounding.* With `CLAUDE_AUTO_BACKGROUND_TASKS` set to `1`, automatic backgrounding of long-running agent tasks is force-enabled, and a subagent moves to the background after approximately two minutes. One exception applies: when Claude has queued a tool call such as a file edit behind the subagent, the subagent finishes in the foreground before that call starts. From v2.1.212, the variable also backgrounds long MCP tool calls automatically in non-interactive mode.

*Stalls.* `CLAUDE_ASYNC_AGENT_STALL_TIMEOUT_MS` is the stall timeout for subagents, in milliseconds, and from v2.1.286 it covers workflow agents too. The default is `600000`, or 10 minutes. That default is not fixed: raising `CLAUDE_STREAM_IDLE_TIMEOUT_MS` while the stream watchdog is on lifts it as well.

*Silent streams.* Stream watchdogs abort a long silent pause in a model response, and there is a byte-level one and an event-level one. `CLAUDE_BYTE_STREAM_IDLE_TIMEOUT_MS` sets the byte-level timeout and overrides `CLAUDE_STREAM_IDLE_TIMEOUT_MS` for that watchdog only, so the event-level watchdog is unchanged. Claude Code clamps the value to between 10 seconds and 30 minutes.

*Compaction.* `CLAUDE_AUTOCOMPACT_PCT_OVERRIDE` takes a percentage from 1 to 100 of the auto-compact window and triggers auto-compaction at that point, in main conversations and subagents alike. Lower values compact earlier, while higher ones stop at the window's default threshold. It applies only in sessions that compact before the model's context limit. On native 1M models outside cloud sessions, it makes the default window 1M.